**Recognizing fixes made outside the scanner**

Most fixes, Anthropic says, happen outside the tool that found the issue. To account for this, open vulnerability findings can be compared with changed code and marked fixed once the fix lands, no matter whether it came from Claude Code or from some separate process. An issue that is found again later causes its finding to reopen on its own. Claude Security has worked this way since its October 21, 2026 release.